The `sub` claim is the stable identifier for a person's Claude account within one OAuth app, and in signing in with Claude it carries over unchanged through a token refresh. A refresh whose scopes include `openid` returns an ID token, and its `sub` equals the value that the app received at sign-in. Handle `sub` as an opaque, case-sensitive string of up to 255 ASCII characters, without parsing it. Signing in with Claude is a Beta Service, so its endpoints, parameters and behavior can change.